**Q: Auto-pagination is handy, but I'd rather decide myself when the next page gets fetched. What does the Anthropic Python SDK offer on a `list()` page?**

The page object returned by `list()` has three methods and two attributes for manual paging. The methods are `has_next_page()`, `get_next_page()` and `next_page_info()`. The attributes are `data`, holding the items of the current page, and `last_id`, the pagination cursor. With Claude Message Batches:

```python
first_page = client.messages.batches.list(limit=20)

for batch in first_page.data:
    print(batch.id, batch.processing_status)

print(first_page.last_id)  # cursor

if first_page.has_next_page():
    second_page = first_page.get_next_page()
```

Reading `data` is appropriate here because you want one page at a time. When the goal is the complete set, iterate over the `list()` return value directly instead.